**Q: I'm nervous about using Slack from Claude. Doesn't it fire off messages with no chance for me to look at them first?**

The Slack interactive connector gives you that chance. Anthropic's January 26, 2026 announcement lists the tool as Slack (from Salesforce) and says you can generate message drafts, "format them your way, and review before you post." Drafting, editing and sending happen in a formatted preview inside the Claude conversation. The connector also lets you search and retrieve Slack conversations for context. It is one of the interactive connectors built on MCP Apps, an extension to the Model Context Protocol that lets tools show a user interface within the chat.